Fatima, a junior developer at a clinic-booking startup, is setting up her first Zoom integration and needs to tell the operations lead which settings to have ready. She wants to separate what is always needed from what depends on the situation.

She is using Zoom Rivet, whose module clients combine token handling, a webhook receiver and REST wrappers. The rivet-sdk skill in the partner-built Zoom plugin (anthropics/knowledge-work-plugins) sorts the client options into three groups. `clientId` and `clientSecret` are required. `webhooksSecretToken` is often required. `accountId`, `installerOptions`, `receiver`, `port` and `tokenStore` are conditional.

Fatima can ask for `clientId` and `clientSecret` outright, flag `webhooksSecretToken` as likely, and go through the five conditional options against her design. If her app runs several modules, for instance, the skill says to assign unique ports.